**Q: Why does a new MCP inspector need a whole working group? Couldn't one maintainer just build it?**

The work crosses boundaries that no single maintainer owns today. Inspector V2, the redesigned Model Context Protocol (MCP) inspector, spans UI, protocol tooling and test infrastructure, so it requires collaboration across maintainers. The MCP Inspector V2 Working Group delivers two things to tie those areas together. One is Inspector Core, a shared architecture that maximizes code reuse across the Web, CLI (command-line) and TUI (terminal UI) implementations of the Inspector. The other is a comprehensive testing apparatus that covers all of the Inspector surfaces.